Hana writes documentation for a robotics startup. The instructions she wants Claude Code to follow in a GitHub workflow have grown to several paragraphs, and they clutter the workflow file. She would like to keep them in a separate text file.

The Claude Code Base Action (`anthropics/claude-code-base-action`), which runs Claude Code in GitHub Actions, accepts its prompt in two ways. The `prompt` input holds the prompt text itself, while `prompt_file` holds a path to a file that contains the prompt. Neither is required on its own, but one of the two must be provided, and they cannot both be used. Hana therefore removes `prompt` when she adds `prompt_file`:

```yaml
- name: Run Claude Code with prompt file
  uses: anthropics/claude-code-base-action@beta
  with:
    prompt_file: "/path/to/prompt.txt"
    claude_args: '--allowedTools "Bash(git:*),Read,Glob,Grep"'
    anthropic_api_key: ${{ secrets.ANTHROPIC_API_KEY }}
```